The fix for a sluggish booking system is clear to a backend engineer at a clinic-scheduling startup: restructure a table, change what an endpoint returns, and put a cache in front of repeated reads. He wonders whether an assistant in his browser is enough to carry that out.

Anthropic's article "Optimize code performance quickly" (October 6, 2025) says it is the terminal integration of Claude Code that matters here. In its words, that integration "is essential for implementing optimizations that touch database schemas, API contracts, or caching layers." His plan involves all three. Claude Code is an agentic terminal tool that integrates with the development environment and directly implements optimizations across multiple files, whereas Claude.ai analyzes pasted code and recommends changes. He installs Claude Code with `npm install -g @anthropic-ai/claude-code`, then runs `claude` in the project.